Yusuf's command-line agent has an ID and knows which login service protects the HTTP-based MCP server it wants. He is about to launch the user's browser and wants to know what must be ready first.

In the MCP authorization flow (specification version 2026-07-28), the client does four things at this point. It generates PKCE parameters, which supply the `code_challenge` sent now and the `code_verifier` sent later in the token request. It includes the `resource` parameter. It applies the scope selection strategy, preferring the `scope` from the 401 response's `WWW-Authenticate` header and falling back to `scopes_supported`. It also records the expected issuer, which MUST be the `issuer` value from the authorization server's validated metadata. Then it opens the browser at the authorization URL with `code_challenge` and `resource`, and the browser sends the authorization request.